**Q: We already have a shopping chatbot in production. Is there something in Anthropic's commerce-agents repo for checking it against their design, or is it all for new projects?**

Yes, `/review-commerce-agent` does that. It is a command in commerce-builder, the Claude Code plugin in the GitHub repository anthropics/commerce-agents. It maps a shopping or merchant agent you already run or are building, compares it row by row with the `anthropics/commerce-agents` reference implementation, and converts the rows you pick. Use it when an existing commerce agent, assistant or chatbot needs a review, or when its latency, cost, UI or safety should be brought in line with the reference. Starting a new agent is a different job, handled by the plugin's `/scaffold-commerce-agent` command.